Cost is a tiebreaker, not the first filter, in picking a grading method for an eval of a Claude app. The candidates are the methods that genuinely measure what the app's owner cares about, and the cheapest of those is the one to choose. The limit on this rule concerns properties that need judgment: they should not be given to a programmatic check (grading by code, such as exact match) merely because it saves money.